**I'm new to this and do most of my analysis in Jupyter. Which notebook tool does the Data Analyst plugin in anthropics/knowledge-work-plugins come with, and is mine on the list anywhere?**

The notebook server included with Anthropic's Data Analyst plugin is Hex. Jupyter does appear, but as one of the other options, alongside Deepnote and Observable. The plugin's files refer to this category with the placeholder `~~notebook`, which stands for whichever notebook tool you connect. Its CONNECTORS.md says that the plugin's `.mcp.json` pre-configures specific MCP servers (the servers through which tools are connected) and that any MCP server in a category works, so Hex being the included one doesn't limit you to it.